Hive is a plugin listed in the Claude marketplace, at claude.com/marketplace/plugins/hive. Its listing describes its job in one line: "Manage projects, tasks, approvals, resources, and customer work in Hive." Once added to Claude, the plugin links Claude to a Hive workspace, where those projects, tasks, approvals, resources and customer records are kept.